**`files` setting in `compose.config.yaml`**

The `files` setting in `compose.config.yaml` defines the file store for a Docker Compose stack of self-hosted Claude Managed Agents. With the value below, the preview Files API keeps file contents in the stack's `files` volume:

```yaml
files:
  store: {backend: directory, directory: {path: /srv/files}}
```

Take care when tearing the stack down. `docker compose down -v` deletes the volume, and every file stored in it goes too.